**An admin sent me two strings for our MCP tunnel. How do I tell which goes where, and does anything verify them?**

The one that starts with `tnl_` is the tunnel ID, and the hostname is the tunnel domain. In a Docker Compose install of a Claude Enterprise MCP tunnel, they go in `.env`:

```bash
TUNNEL_ID=tnl_01...
TUNNEL_DOMAIN=abc123.tunnel.anthropic.com
```

Verification is a job for a person. The setup component can't detect a wrong domain, so ask an Owner to compare both values with the tunnel's page in claude.ai. For a Helm install, the Owner checks `values.yaml` instead of `.env`. The pair belongs to the tunnel, so if you later deploy another install of that same tunnel, use the same ID and domain again.